Platform-level overrides are the first of the four levels that determine feature access in a Claude Enterprise organization. At this level, Anthropic may force-enable or force-disable some features as part of the organization's contract. These overrides can't be changed in organization settings. The three levels that follow are the organization-level setting, custom role permissions, and the user-level setting.